**Code review: a Claude Code subagent definition with silent mistakes**

Submitted file, `.claude/agents/refactorer.md`:

```markdown
---
name: refactorer
description: Refactors a module when asked to restructure code
max_turns: 20
disallowedtools: NotebookEdit
isolation: worktree
---

You restructure code without changing its behavior.
```

**Required fields: fine.** Claude Code needs only `name` and `description` in a subagent's frontmatter, and both are present.

**`max_turns` and `disallowedtools`: must change.** Multi-word field names are camelCase and must match exactly. Claude Code skips an unrecognized field without raising an error, so this subagent has neither the turn limit nor the tool denial that the author intended. The corrected lines are:

```yaml
maxTurns: 20
disallowedTools: NotebookEdit
```

**How to catch this before review.** On Claude Code v2.1.296 or later, start the session with the debug flag:

```bash
claude --debug
```

Then search the log at `~/.claude/debug/<session-id>.txt` for the phrase `does not recognize or apply`. The search finds misspelled top-level fields in a subagent that loaded. A file that didn't load at all is a separate problem.

**`isolation: worktree`: approved, with a note.** This setting runs the subagent in its own git worktree. Its Bash and PowerShell commands fail with an error if their working directory resolves to the main checkout, so the system prompt shouldn't direct it to run commands from there.